# Questions and answers about Claude Chat and Claude Cowork

**Are Chat and Cowork different Claudes?**
No. It is the same Claude, used in two ways. Chat is a conversation that you guide with each turn. Cowork is a handoff: you explain the goal, Claude works through your files and tools, and a finished result is waiting when you come back.

**How much of my attention does each one take?**
Chat has you present throughout, turn after turn. Cowork asks for one description of the job, after which you check back on it.

**What do I receive at the end?**
From Chat you get text, which you read, copy or take somewhere else. From Cowork you get a finished file or an action that has been performed.

**Where can I use Chat?**
Chat is available across the Claude apps: on the web, on mobile and in the desktop app. It starts instantly.

**Will Chat know who I am next time?**
Chat remembers you across conversations by means of Memory.

**I repeat the same job every week. Which mode can take it over?**
Cowork can. Its tasks are able to run on a schedule that you define, so recurring work gets done without you launching it. Scheduled tasks are not a Chat feature.

**Can you give an example of each?**
Asking from your phone how to word a tricky sentence is a Chat exchange, and you copy the answer into your draft. A summary document that should be rebuilt from your files each week is a scheduled Cowork task, and the result is the document itself.